Meeting transcripts can be long, so a note-taking product splits them into batches no larger than a fraction of its token ceiling. The code learns that ceiling from OpenAI's `x-ratelimit-limit-tokens` header. While evaluating `claude-sonnet-4-6` with the OpenAI Python SDK, the developer saw the header was absent and hard-coded a guess.

The guess can go, because the number is available under another name. Anthropic's OpenAI SDK compatibility layer, which answers OpenAI SDK requests at `https://api.anthropic.com/v1/`, does not return `x-ratelimit-limit-tokens`; it puts the token limit in `x-ratelimit-tokens`. A helper that receives the response headers as a dictionary reads it like this:

```python
def token_limit(headers):
    return headers.get("x-ratelimit-tokens")
```

Of the token rate-limit headers, only the limit has a different name. `x-ratelimit-remaining-tokens` and `x-ratelimit-reset-tokens` keep OpenAI's names and are fully supported on the Claude API.